**We have three buckets hooked up to Claude as customer-owned storage. Which of them can I watch with webhook subscriptions, and under what event names?**

That depends on what each bucket does. Organization webhooks (beta, Claude API) offer two event types for these buckets, which the Admin API calls External Storage. `external_storage.failed` means that a bucket failed Anthropic's daily check. `external_storage.recovered` means that it passed a check again after `external_storage.failed` was sent.

The daily check looks at two kinds of bucket: any that a workspace uses for Sealed Safety Data, and any in the `draining` status, which workspaces have stopped using. If one of your three receives only Transcripts and Safety Cases, don't rely on these events for it. Your organization also needs organization webhooks turned on.